Registration status of an uploaded plugin version's skills is not exposed by any field in the Claude Plugins API, and it can be incomplete after upload failures other than `registration_pending`. When members cannot use a plugin's skills, rule out the version's content scan and the plugin's installation settings first. An unpinned plugin then follows the `registration_pending` steps, which upload the same files again. A pinned plugin needs the files uploaded as a new version, followed by setting `served_version_id` to that version. While a plugin is pinned, an upload registers nothing, and neither does setting the version already served.